Several accountants-turned-scripters at Mei's firm run code in a Linux distribution on their Windows PCs, and their sessions keep showing a notice about the organization's policy. Mei, the IT lead, has been considering copying every rule by hand into the Linux side.

One setting addresses the cause. The notice in a Claude Desktop Code session in WSL (Windows Subsystem for Linux) means that Claude Code managed settings replaced her Claude Desktop policy and a limit from that policy is missing. Claude Desktop 18.19841.0 or later runs this check. To fix a distribution, Mei sets `parentSettingsBehavior` to `"merge"` in the Claude Code managed settings that the distribution uses. The notice shows `wsl:<distribution>`, which tells her which distribution to work on. Once the value is in place, she has the user start a new session to check the fix.